# Attributing Claude API costs to workspaces

Cost attribution means assigning spending to the teams or projects that caused it. With the Usage & Cost Admin API, the unit of attribution is the workspace, and the tool is grouping. A request to the `cost_report` endpoint that includes the following Python parameter returns costs broken down by workspace and by cost description:

```python
"group_by[]": ["workspace_id", "description"]
```

One group needs special care. The default workspace is reported with a null `workspace_id`, which Python reads as `None`. An attribution report should keep those results and give them a label of its own choosing.

Correct attribution also depends on reading the whole result set. Both `cost_report` and `usage_report/messages` are paginated in the same way. Each response has a `has_more` flag. While it is true, the client copies the response's `next_page` value into the `page` parameter and asks again. A false `has_more` or an empty `next_page` ends the sequence:

```python
if not response.get("has_more", False):
    break
next_page = response.get("next_page")
if not next_page:
    break
```

At the top of the next iteration, the token is attached to a copy of the original parameters:

```python
current_params = params.copy()
if next_page:
    current_params["page"] = next_page
```

The CSV export examples in the Claude Cookbook add a ceiling of `max_pages = 20`, so their loops stop after twenty requests even if more pages remain.

Finally, the schema is not frozen. As the API matures, its field names and available options may evolve. A production report that meets a description or other value it has never seen should handle it gracefully instead of failing.